Parallel tool use means that Claude calls more than one tool in a single response. The Claude API has it enabled by default, so no parameter is needed to opt in. Claude 4 and later models issue parallel calls when a request benefits from multiple tools. Opting out is the step that takes configuration: add `disable_parallel_tool_use: true` inside the request's `tool_choice` object.